**`plugin_not_available` and the eight checks on added plugins**

`plugin_not_available` is returned with `400` by a Bundle plugin update in the Claude Tag API (beta, Claude Enterprise organizations only) when an added plugin fails a check. "Added" means the Bundle doesn't hold it yet; plugins already there aren't checked. The eight conditions concern owner, marketplace, approval, content scanning, group settings, the plugin setting, the marketplace default, and skills. A single refusal means the API stores nothing from the request. Organizations with restricted changes might find that they can't add any plugin.